Claude Code can run terminal commands. It can execute your build script, run your tests, and install packages. The results are not just displayed and ignored: Claude Code uses the output of a command to decide what to do next. This is part of how Anthropic's agentic coding tool works as an AI agent, performing actions toward a defined goal.